**Q: One of our analysts keeps running out of usage in Claude for Government. If I make her an Owner, will she get more models and higher limits?**

No. In Claude for Government, a role such as User, Owner or Primary Owner only determines what a person can do in the admin portal. It has no effect on which Claude models she can use or how much she can use them. Promoting her to Owner would let her manage your organization's users, seats and settings, and her usage limits would stay the same.

Model access and usage come from her seat tier. Each tier has a set of allowed models plus a 5-hour and a 7-day spend limit per user. To change those for her, use the **Seat tier** dropdown on her card on the **Users** page.